Owen rebuilds each streamed reply from the Claude Messages API so that his debugging assistant can send the conversation back on the next turn. His handler keeps the reasoning text and throws away a late update holding an unreadable string, which he took for noise.

That string is the thinking block's `signature`, an opaque value used to verify that Claude generated the block when it is passed back to the API. In a stream it arrives as a `signature_delta`, one of the delta types of `content_block_delta`, just before the block's `content_block_stop` event. Owen does not need to interpret it. His Python stores it with the block it belongs to:

```python
if event["type"] == "content_block_delta":
    delta = event["delta"]
    if delta["type"] == "signature_delta":
        signatures[event["index"]] = delta["signature"]
```

He treats a thinking block as complete only after `content_block_stop`, so the signature is already captured.